**Q: A FHIR Condition seems to have two different status fields, and I keep mixing them up. Which values go in which?**

The two fields are `clinicalStatus` and `verificationStatus`, and the `fhir-developer-skill` in Anthropic's anthropics/healthcare repository lists six values for each. Condition.clinicalStatus takes:

```
active | recurrence | relapse | inactive | remission | resolved
```

Condition.verificationStatus takes:

```
unconfirmed | provisional | differential | confirmed | refuted | entered-in-error
```

No value appears in both lists. `resolved` and `remission` belong to clinicalStatus, while `confirmed`, `refuted` and `entered-in-error` belong to verificationStatus. The skill says that invalid enum values must return `422 Unprocessable Entity`.